**Glossary: terms for reaching the Claude API with `ant` CLI credentials**

**`ant`.** The command-line tool for the Claude API. Its `ant auth` subcommands handle logging in and let other HTTP clients make use of that login.

**`ant auth login`.** The command that creates the login credentials. They are the ones to use when calling the API with `curl` or another HTTP client outside a CI system.

**Access token.** The value that a logged-in developer presents to the API. It travels in the `Authorization` header as a bearer token.

**Active profile.** The profile whose access token `ant auth print-credentials --access-token` prints.

**`ant auth print-credentials --access-token`.** One of two subcommands that support using a login from a script or separate client. It outputs the active profile's token. An expired or nearly expired token is refreshed first, so the caller can take the output and put it straight into a header.

**`ant auth status`.** The second supporting subcommand. It answers the question of which organization and workspace the CLI is logged in to right now, and it issues a warning if an environment variable is overriding the login.

**Workload Identity Federation.** The authentication method for calling the Claude API in CI. A pipeline uses it in place of `ant auth login` credentials.

The two supporting subcommands divide the work: one confirms the identity, and the other supplies the token.

```bash
ant auth status
ant auth print-credentials --access-token
```